One developer looks after two products at a restaurant-software company, both calling the Claude API. The menu-description writer is fast enough but expensive. The drive-through ordering helper is affordable but leaves customers sitting in silence.

These are different problems, and the claude-api skill has a sibling workflow for each, chosen by whichever constraint binds. When spend is the problem, `cost-optimize` applies, so the menu writer gets `/claude-api cost-optimize`. When response time is the problem, `latency-optimize` applies, which fits the ordering helper.

Picking the right one matters because several cost levers add latency, batch processing above all, as does re-running failures at higher effort. Running the cost workflow on the ordering helper could therefore make the pauses longer. Should a product turn out to be constrained on both, the developer reports seconds beside dollars for each change.